**Does adding examples always improve Claude's SQL accuracy?**

*Everyone says few-shot beats a bare prompt. I've treated that as a law.*

One recorded run contains an exception. The Claude Cookbook guide "Text to SQL with Claude" (September 23, 2024) compared four prompt styles on two older models. Few-shot means example queries in the prompt, chain-of-thought (CoT) means Claude explains its reasoning before the SQL, and RAG (retrieval augmented generation) means retrieving the relevant schema. The pass rates were:

| Prompt | Claude 3 Haiku | Claude 3.5 Sonnet |
|---|---|---|
| Basic | 83.3% | 88.9% |
| Few-shot | 77.8% | 94.4% |
| CoT + few-shot | 88.9% | 100% |
| RAG + few-shot + CoT | 88.9% | 100% |

For Claude 3 Haiku, few-shot alone scored below the basic prompt, while Claude 3.5 Sonnet improved with it. Re-run `promptfoo eval` for current models.